# Decision Guide: Can Your Enterprise Run Claude in Its Own Data Center?

Claude via AWS AI Factories, which Anthropic announced as available on Dec 2, 2026, lets enterprises run Claude in their own data center so that inputs and outputs stay on premises. Four questions show whether the offering fits an organization and what to do next.

**1. Do you want Claude's inputs and outputs kept on premises?**
That is the result Anthropic describes for Claude via AWS AI Factories. What goes into Claude and what comes back both stay on premises.

**2. Are you in an approved geography?**
Availability depends on location. Anthropic offers Claude via AWS AI Factories in approved geographies, so an enterprise has to be in one of them to use it.

**3. Can you provide space, power, and cooling?**
These three items are the customer's contribution. The deployment sits in the enterprise's data center, and the enterprise supplies the room for it, the power that runs it, and the cooling.

**4. Does an AWS-operated deployment suit you?**
The deployment is dedicated, and AWS both builds and operates it. The facility is the customer's own, while construction and operation of the deployment fall to AWS.

**Next step.** An enterprise that wants to ask about running Claude in its own data center should contact its Anthropic account team.